**Q: What should be on my checklist before passing a refused request along to a different model?**

Two items. On the Claude API, the model that takes over a refused request is called a fallback model, and handing a request to one raises a pair of questions:

1. Which models can take over this refused request?
2. What has to change in the request when one of them does?

Picking an eligible model answers only the first question. The second concerns the request itself, and it needs its own check. Anthropic's reference page "Fallback models" addresses both: it says which models can step in after a refusal and what to adjust in the request for the handover.